**Q: Checking my understanding of the Claude Platform's beta Bedrock API: with an S3-backed session, a successful Send Events call doesn't prove the sandbox started. Correct?**

Correct. In a beta Bedrock API session that has an `s3_mount` or `s3_object` resource, Send Events (`POST /anthropic/v1/sessions/{session_id}/events`) does not wait for the session's sandbox, and the request still succeeds if the sandbox does not start. Success and a running sandbox are therefore separate things in such a session. Messages that the session accepted are kept even when the sandbox does not start, so do not send them again. In these sessions, `session.error` events report a failed mount or copy, or a `working_directory` that cannot be created, and can report other causes.